Teachers at a school district try to connect Claude to their calendars and get `AADSTS65001` at sign-in. Ingrid, the district's administrator, took over the rollout midway from a colleague.

For the remote Microsoft 365 connector in Claude Desktop on 3P, this error means admin consent is required: a consent step in the setup was not completed or was skipped. The fix is to complete admin consent. One such step is consenting Anthropic's connector app into the Microsoft Entra tenant. A Global Administrator or Cloud Application Administrator opens this URL with the Directory (tenant) ID filled in:

```text
https://login.microsoftonline.com/YOUR_TENANT_ID/adminconsent?client_id=07c030f6-5743-41b7-ba00-0a6e85f37c17
```

Accepting approves every listed permission for all users in the tenant, including write scopes such as `Mail.Send`. If Ingrid wants the connector read-only, she revokes the write scopes afterward. If that consent was already given, she looks for another consent step in the setup that was skipped.